**Getting a machine ready to build a first MCP server for Claude**

Sending a prompt with `claude -p` works only from a signed-in account, which is why Claude Code (Anthropic's command-line coding tool) has to be installed and signed in before following the quickstart "Build your first MCP server for Claude". The JavaScript server occupies one terminal window while it runs, so a second window is needed for typing commands. Running `node --version` should report 18 or later; Node.js 22 is the version the quickstart was verified on. npm needs no separate install because Node.js includes it.